**Why the modeling job is divided three ways**

A solutions architect reviewing an agent design for a private equity firm notices that building one spreadsheet involves three separate workers. She asks what the division buys when the data providers are already trusted.

The Model Builder managed-agent template, in Anthropic's anthropics/financial-services repository, uses a task-decomposition split: the job is divided among three leaf workers, each with its own tools. They are `data-puller`, `builder` and `auditor`. The template's inputs come from trusted MCPs, so the split serves two stated purposes, artifact isolation and re-verification.

Exactly one worker holds the `Write` tool, and that worker is `builder`. The other two have only `Read` and `Grep`. Re-verification falls to `auditor`, which re-checks ties and balances after `builder` writes `./out/model.xlsx`.